The marketing lead at a mattress company wants a product name that simply describes what the product does, and in-house counsel suspects that is a problem. Counsel runs `/ip-legal:clearance` from the ip-legal plugin in Anthropic's claude-for-legal repository. The skill performs a knockout check, a test for intrinsic bars such as generic, descriptive, deceptive, geographic or surname marks. When that check finds an issue, the skill's next steps offer two paths: reframe the mark, or accept the descriptiveness bar and plan for secondary meaning over time. Either way, the mark is routed for attorney review before anyone adopts it. The memo template's sample wording for this case reads: "Reframe the mark — current form is descriptive and will require secondary meaning". The output is a triage rather than a clearance opinion, so the attorney makes the decision.